Zero data retention (ZDR) eligibility extends to the blocks in which Claude returns its reasoning, although Covered Models are subject to restrictions. Those blocks are also a stable feature on seven platform options: Claude Models on Google Cloud (Google managed), Claude Models on Google Cloud (Anthropic managed), Microsoft Foundry, Claude Platform on AWS, Amazon Bedrock (bedrock-runtime), Amazon Bedrock, and the Claude API itself. They are known as thinking blocks.